**The URL has the session ID before the thread ID, so I passed them to `retrieve` in that order. Correct?**

No, the Python SDK for Claude Managed Agents (beta) doesn't mirror the URL order. For `GET /v1/sessions/{sid}/threads/{tid}`, the thread ID is the first argument and the session goes in the `session_id` keyword. Archiving, listing events and streaming events follow that pattern too. Only `.list` differs, since it needs nothing but the session ID.

```python
threads = client.beta.sessions.threads

threads.list(session_id)
threads.retrieve(thread_id, session_id=session_id)
threads.archive(thread_id, session_id=session_id)
threads.events.list(thread_id, session_id=session_id)
threads.events.stream(thread_id, session_id=session_id)
```

These methods cover the threads of a multiagent session, where each agent has its own context-isolated event stream. The SDK sets the `managed-agents-2026-04-01` beta header on these calls for you.